An agent whose whole purpose is delivery can prove its content and format before it sends anything. Its first version (v0) outputs a file holding the exact ticket text, email or Slack message, or a payload true to the endpoint's schema, which the founder pastes or sends by hand. Only the sending remains for the following version. Where a connector can't be wired yet, a stubbed custom tool or an outbox receives schema-true payloads, leaving a single-step swap to the real connector in v1. Anthropic's launch-your-agent skill for Claude Managed Agents uses this as its connector-mocking pattern.